**Path B in the claude-for-manufacturing geometry estimate**

Path B is the route in the claude-for-manufacturing plugin's geometry estimate contract (in Anthropic's claude-plugins-official repository) where a different prior part's model is adapted and saved as new. The estimate sets `model.origin: adapted_from_prior` and names the model it started from in `base_model_ref`. In the contract's sample, that reference records that the prior model's version was read again after the run. A question then asks the estimator to confirm the changed dimension and notes that the prior model was untouched.

```yaml
geometry_path: B
model:
  origin: adapted_from_prior
  base_model_ref: "fusion://Fairview/parts/PN-4402-A v7 (version read again after the run: v7)"
  document_ref: "fusion://Fairview/estimates/EH-RFQ-0930_L1_PN-4402-C_R1"
```